**Auditing Claude Code plugins with OpenTelemetry**

*Q: We already collect OpenTelemetry from Claude Code. Can it show which plugins people install and run? The names I'm seeing look blanked out.*

Two events cover this. `claude_code.plugin_installed` records installs, such as those made with the `/plugin` command. `claude_code.plugin_loaded` records each enabled plugin when a session starts, so it shows what is active on a machine.

The blanked names are the default behavior: both events redact or omit the names of third-party plugins and third-party marketplaces. To have those names reach your telemetry backend, set this environment variable:

```
OTEL_LOG_TOOL_DETAILS=1
```

Without it, the events still arrive, but with third-party names hidden or missing.